A forum platform already has a standard OpenID Connect library and wants to add Claude accounts as a login option. In the first test, the library, left on RS256, rejects the ID token's signature.

The library's standard fits, with two caveats. For signing in with Claude, a Beta Service, the flow and ID token follow OpenID Connect Core 1.0, and the discovery document follows OpenID Connect Discovery 1.0. The known exceptions are these:

* ID tokens default to ES256, whereas OpenID Connect's default is RS256.
* An app can't require a new sign-in.

The forum can set its library to accept ES256, or switch its app to RS256 in the Claude Console. Except during a switch, it accepts only the algorithm that the app is set to. Pushed authorization requests (RFC 9126) are optional, so the forum can go without them.